Arm 3's success target, in the three-arm protocol for Claude API preserved-thinking migrations, has two parts. The fixed harness, run with `drop_block`, should produce no `prefix_binding_mismatch` entries on the test slice, and its eval score should be within noise of Arm 1, the existing score of the original harness. Those entries appear in `input_transformations` when a replayed `thinking` block no longer matches the conversation before it, on models with preserved thinking such as Claude Fable 5.2.